With prompt caching already set up, a long Claude API prompt may still carry material that a given task never touches, such as instructions for a different kind of request. Removing that material, or deferring it, is the next move against the wait caused by re-reading the prompt on each call. This is the input-tokens lever. It follows caching in the sequence: cache the long prompt first, then trim or defer whatever the task doesn't use.